**Q: So the file lands in my storage, great, but then my tool never runs. My MCP server gets one call from Claude and nothing after. Is the bug in my server code?**

Look at your storage first. An upload from Claude takes two calls to your server, and the tool runs on the second one. When storage receives the upload and no second call arrives, check how the storage responded to the upload. Typical problems are a redirect, a response that came too late, or a response sent before it had the whole file.

On timing, storage must respond within 60 seconds of the last byte. It must also receive the upload and respond within the longer of 80 seconds, or 30 seconds plus 1 second for each 4 MiB.